**`--client-id` and `--client-secret` on `claude mcp add`**

`--client-id` and `--client-secret` are flags used with the `claude mcp add` command in Claude Code. They supply pre-configured OAuth client credentials for an MCP server. Claude Code 2.1.30 (February 3, 2026) added this capability for MCP servers that don't support Dynamic Client Registration, and the release named Slack as an example of such a server.